**Q: I thought every Slack channel set up in Claude Tag had a writable reply mode. Are there really exceptions?**

There are. Some channels can't store any reply mode, whichever of the four types you pick (`automatic`, `mention_only`, `always_awake` or `thread`). A channel stored under an Enterprise Grid's ID can be one of them.

In the Claude Tag API, which is in beta and limited to Claude Enterprise organizations, sending such a channel a `reply_mode` other than `null` returns `400`. A well-formed object like `{"type": "mention_only"}` is refused too, so correcting the payload won't help. These channels keep the mode that people choose in Slack. If one needs to behave differently, ask someone to pick the mode in Slack, and leave `reply_mode` out of your requests for that channel.